`GetVideoConnQuality` is the meeting service method in the Zoom Meeting SDK for Windows that reports video connection quality for the local user. Called with `true`, it returns the quality of the video that user is sending; called with `false`, the quality of the video that user is receiving. The result is a `ConnectionQuality` enum value. The Zoom plugin's service quality example gives one requirement: at least 2 users must be sending/receiving video.

```cpp
// Get quality of video YOU ARE SENDING
ConnectionQuality sentQuality = meetingService->GetVideoConnQuality(true);

// Get quality of video YOU ARE RECEIVING
ConnectionQuality receivedQuality = meetingService->GetVideoConnQuality(false);
```